A contractor is updating a customer-success bot that attends calls hosted by other companies, and she needs the correct order of steps under Zoom's newer rule. The bot-authentication reference in the partner-built Zoom plugin for Claude gives a post-February 2026 flow for external meetings. It uses an OBF (On-Behalf-Of) token, which ties the bot to a specific user present in the meeting:

```javascript
const signature = await generateSignature(sdkKey, sdkSecret, meetingNumber, 0);

const obfToken = await getOBFToken(accessToken, meetingNumber);

// ... implement retry logic ...

await ZoomMtg.join({
  signature: signature,
  sdkKey: sdkKey,
  meetingNumber: meetingNumber,
  passWord: password,
  userName: "Meeting Bot",
  obfToken: obfToken,  // For external meetings
});
```

She generates the always-required JWT signature, then gets the OBF token for the meeting number. The third step is waiting, with retry logic, for the authorizing user to join, because the token requires that user's presence. The last step calls `ZoomMtg.join` with `obfToken`.